**Going further with a Claude Code plugin**

Mateus maintains a plugin for his game studio's Claude Code users. He keeps a list of ideas he shelved because they needed to change how Claude Code itself behaves, beyond what he could reach from a plugin at the time.

The feature to look at is Claude Mods. Claude Code 2.1.287, released on October 1, 2026, added them so that plugins could modify deeper Claude Code behavior. The same release shipped a built-in mod called "You should know". Version 2.1.288 (October 2, 2026) then added `$.ui.selection()` for mods, which returns the text last selected in fullscreen mode.

Before reopening his list, Mateus confirms which version his machine has installed, since Claude Mods arrived in 2.1.287:

```
claude --version
```